**Q: Reading through the output of the Claude Cookbook calculator example, I noticed a chunk in `<thinking>` tags before the tool call. What was Claude doing there, and is that part of the tool call?**

That was Claude's reasoning, and it sat in an ordinary `text` block separate from the `tool_use` block (the tool call) that followed. In the recorded output of "Using a calculator tool with Claude" (April 3, 2024; Python SDK, model set to `claude-opus-4-1`), Claude made two checks for "What is 15910385 divided by 193053?". It first identified the calculator as "the appropriate tool to answer this request, since it can perform basic arithmetic operations like division." It then noted that the tool required one parameter, `expression`, and confirmed that the user had supplied the full expression before proceeding with the call.